**Q: I'm new to this. Qualitative projects pile up a lot of interviews, so does Claude help Quillit handle more of them at once?**

A: It does, according to Anthropic's case study on Quillit, the Civicom product that uses Claude for qualitative market research. The case study says Quillit processes more interview data simultaneously with Claude's expanded context window. A context window is the amount of material a model can take in at one time. Anthropic lists this result alongside Quillit's other outcomes, including report writing time reduced by up to 80% and citation accuracy of 89-98% with Claude 3.5.